**Repository audit: finding every Claude call path with text search**

A large codebase can reach Claude in three ways that matter here: through Claude Models on Google Cloud (Anthropic managed), through Claude Models on Google Cloud (Google managed), or directly with an API key. Three searches sort the call sites.

```bash
grep -rniE "googlecloud|claude\.googleapis\.com" .
grep -rniE "vertex|rawPredict" .
grep -rn "api\.anthropic\.com" .
```

The first two searches ignore case because the Go SDK writes its names in lowercase. They may also match unrelated code, so compare each hit against the Anthropic SDK client names:

| SDK | Anthropic managed | Google managed |
| --- | --- | --- |
| Base name | `AnthropicGoogleCloud` | `AnthropicVertex` |
| C# | `AnthropicGoogleCloudClient` | `AnthropicVertexClient` |
| Go | `googlecloud.NewClient()` | `vertex.WithGoogleAuth()` |
| Java | `GoogleCloudBackend` | `VertexBackend` |
| PHP | `Anthropic\GoogleCloud\Client` | `Anthropic\Vertex\Client` |
| Ruby | `Anthropic::GoogleCloudClient` | `Anthropic::VertexClient` |

The pattern holds in every SDK: `GoogleCloud` in the client name means Anthropic managed, and `Vertex` means Google managed.

Code that builds URLs by hand is classified by how the URL ends. Anthropic managed requests go to `claude.googleapis.com`, include your workspace ID, and finish with a Claude API path such as `.../invoke/v1/messages`. A Google managed URL closes with `:rawPredict` or `:streamRawPredict`.

Matches from the third search that authenticate with an API key fall outside both Google Cloud offerings. Record them separately, since such calls can be moved to the Anthropic managed offering. If the audit leads to consolidating on one offering, moves run in either direction, with separate steps for each destination.